Half of an open-source project's triage tooling uses the Anthropic Python SDK, and the other half sends plain HTTP. The maintainers want Claude's server-side OpenTelemetry spans to appear under their own in both halves.

The method depends on the client. With the Anthropic SDK, set up SDK tracing and call the SDK from inside one of your spans. This example messages an existing Claude Managed Agents session (beta):

```python
from opentelemetry import trace

tracer = trace.get_tracer("my-service")

with tracer.start_as_current_span("summarize_issues"):
    client.beta.sessions.events.send(
        session.id,
        events=[
            {
                "type": "user.message",
                "content": [{"type": "text", "text": "Summarize the open issues"}],
            },
        ],
    )
```

Your span contains the SDK span, which contains the Claude API span. Send all of them to the same observability platform so it can display one trace.

With other clients, copy the current span's trace context into the request headers, where the API reads it from the W3C `traceparent` header.